When a bus stop is renamed, a transit agency's agent hunts through thousands of timetable files for the old name, then pushes the fix. The searches run one after another, and the developer wonders why they can't overlap.

The agent, built on the Claude API, does everything through a bash tool. Its harness, the code that executes Claude's tool calls, receives only command strings, so it can't tell a parallel-safe `grep` from a parallel-unsafe `git push`. It must serialize them all.

Exposing the searches as dedicated read-only tools changes that. With `glob` for finding files and `grep` for searching their contents defined separately, the harness can mark both as parallel-safe and run those calls together. Anything still arriving through bash, including the push, continues to run serially.